After each test run of his Claude Code plugin, Kwame copies the scores from his terminal into a spreadsheet. He then opens the saved files and checks them line by line, in case the numbers differ.

That cross-check is unnecessary. `claude plugin eval` (Claude Code v2.1.269 or later) runs a plugin's test cases and shows the outcome in three forms: the summary table in the terminal, the JSON result in `aggregate-result.json`, and the HTML report in `report.html`. All three render the same result data.

Kwame can therefore pick a form by its reader. The table suits a glance at the shell, the JSON suits a script, and the report suits a person who wants to read through the runs. If he passes `--json`, the run is quiet and prints no progress lines or summary table.